Firewall changes at a regional retailer take two weeks to approve, so the network engineer wants everything for the upcoming Claude rollout in a single request. The company will send model requests through its own cloud provider.

That rollout is Claude Desktop on third-party (3P), the deployment mode of Claude Desktop that uses an inference provider the organization configures. Allowing network access is the third of its five setup steps, and it comes before the configuration is delivered and the app is installed. The engineer must allow the deployment's required hosts through the firewall.

Before filing, she should ask how the configuration will reach devices. If the team plans to use the Enterprise Admin Console, which is one of three delivery options alongside device management (MDM) and a bootstrap server, she must also allow the console's sign-in and configuration hosts.